A developer has found a bug in one official Model Context Protocol (MCP) SDK and opened a pull request with a fix. It has not been reviewed yet, and she is thinking of asking the cross-language group to merge it and cut a release.

The MCP SDK Working Group is the wrong place for that request, because day-to-day maintenance of an individual SDK is outside its scope. Issue triage, PR review, and releases stay with that SDK's own maintainers, who also decide its versioning and API design autonomously. To find the right people, she can look them up in MAINTAINERS.md in the modelcontextprotocol/modelcontextprotocol repository on GitHub, which lists the maintainers of each official SDK. Those maintainers decide whether her fix is accepted and when it ships.